The geometry estimate in the claude-for-manufacturing plugin holds no hours, no rates and no prices. It describes the part, and the `quote-build` skill derives hours from that description only after Gate 3 in the RFQ-to-quote chain. The contract gives its reasoning directly: hours derived from a model nobody has confirmed are "a guess with a decimal point". It adds that an estimate which grew an hours column would let an unconfirmed model price a job.